When a developer wants a Claude Managed Agents (beta) agent to run at a chosen level of effort, a bare model ID string such as `"claude-opus-5-6"` has no place to hold that choice. The solution is to write the agent's `model` in object form and add `effort` next to `id`. Five levels exist: `low`, `medium`, `high`, `xhigh`, and `max`. A level can be written as a string, as in `"effort": "high"`, or wrapped in an object, as this `model` value does:

```json
{"id": "claude-opus-5-6", "effort": {"type": "high"}}
```